The stream returned by `client.Messages.CreateStreaming(parameters)` in the Claude API C# SDK sends a request on each pass over it. An `await foreach` loop is one pass, and `.Aggregate()`, which returns the final `Message`, is another. The following code, where `parameters` is a `MessageCreateParams`, therefore makes two requests and should be avoided:

```csharp
var stream = client.Messages.CreateStreaming(parameters);
await foreach (RawMessageStreamEvent streamEvent in stream)
{
    // first request
}
Message message = await stream.Aggregate(); // second request
```

To get events and the message from one request, chain `.CollectAsync(aggregator)` onto the stream instead.